**Q: Even with `disableSideloadFlags` on my machine, the skills I enabled on my claude.ai account should still show up in Claude Desktop's Code tab, shouldn't they?**

No. With the managed setting `disableSideloadFlags` on the computer, Code tab sessions start without the skills enabled for the developer's claude.ai account.

Plugins are affected more widely: Claude Desktop passes none of the plugins it manages to Code tab sessions or to Cowork (local mode) sessions. The HIPAA settings example for Claude Code, in the anthropics/claude-code repository, includes this key, and its README lists both effects among the changes to tell developers about before deployment.